The standard removal procedure for an MCP tunnel in Claude Enterprise permanently retires the whole tunnel, and it is the wrong choice in two cases. If you suspect a compromise, follow the procedure for responding to a compromised MCP tunnel instead. If another cluster or host will keep serving the tunnel, follow the procedure for removing one cluster or host.